**The Gmail connector docs say to search labels by ID, fetched with `list_labels`. So that works, right?**

It does not, according to the Gmail inbox traps guide in Anthropic's Small Business plugin. The guide agrees that the connector's documentation says label search takes IDs instead of display names and points to `list_labels` for getting them. It reports, however, that doing so gives an empty result. No error appears and no warning is raised, so the empty list cannot be told apart from a label that has nothing in it. A mail-reading skill that follows the documented method can therefore search a populated "Leads" label, conclude that there are no leads, and tell the owner so.